When Claude in Slack can't send a `POST`, `PUT`, `PATCH`, or `DELETE` to a host that an admin already allowed, check whether the Claude Tag domain entry is set to **Read-only**, which excludes those four methods. Two related checks apply to the same symptom. A service listening on a port other than 443 needs that port listed in the entry. And the bundles that apply to the channel may hold an entry marked with a **Blocked** badge that covers the request.